**Is the `user_id` on a Compliance API group member specific to groups, or can I reuse it in other calls?**

You can reuse it. List Compliance Group Members returns the same `user_...` identifier that the Activity Feed, the chat list and the remote session list accept. A member record looks like this:

```json
{
  "user_id": "user_01WxYzAbCdEfGhJkMnPqRsTu",
  "email": "priya@example.com",
  "created_at": "2025-06-01T10:00:00Z",
  "updated_at": "2025-06-15T14:30:00Z"
}
```

The person is identified by `user_id` and `email`. For a full name, look the member up in the organization users list (`GET /v1/compliance/organizations/{org_uuid}/users`), where the `id` field is the same identifier and `full_name` holds the name. The members endpoint and the users list both require a Compliance Access Key with `read:compliance_user_data`.